After years studying a single gene, an immunologist suspects that clues to her disease lie in fields she has never trained in, and she has no specialist colleague in most of them. Sarah Kummerfeld, Chief Scientific Officer at the Garvan Institute of Medical Research, spoke to this in Anthropic's Q&A about Garvan's use of Claude. Research, she noted, becomes very focused very quickly, with people working on one gene and a disease that affects it. She said Claude was making research more interdisciplinary, because it lets an individual person interrogate knowledge from many different fields, "including areas well out of the researcher's wheelhouse." In her view, that wasn't possible when a human expert had to be found in every single one of those fields.